**Q: `fdis_` vs `fdrl_`: which one is the rule?**

`fdrl_...` is the rule. Workload Identity Federation for the Claude API uses three resource types, and each ID prefix tells you which one you are holding:

| Prefix | Resource | Role |
|---|---|---|
| `svac_...` | Service account | The named, non-human identity that a federated token acts as |
| `fdis_...` | Federation issuer | An OIDC identity provider registered with your organization |
| `fdrl_...` | Federation rule | The binding between an issuer and a service account |

The distinction matters at token exchange time. The client has to say which federation rule to use, so the ID it supplies for the rule is the one beginning with `fdrl_`.